In-house lawyers who spot a contract problem need to know who can approve it and how to ask, without typing a "hey do you have a sec" note at 5pm. Anthropic's anthropics/claude-for-legal repository on GitHub handles this inside its Commercial Counsel Plugin (commercial-legal). One skill there checks the issue against the escalation matrix that the team has written down, picks the approver, and prepares the approval request. That skill is named escalation-flagger.